**Q: Just checking before I upload some graphics: Claude takes .svg and .webp images too, not only PNG and JPEG, right?**

Right. Anthropic's Claude product overview page says that Claude can understand common image formats, and the ones it names are .png, .jpg, .jpeg, .gif, .svg and .webp. Both of the formats you are asking about are there, along with .gif. The page introduces these six extensions as "Common formats like" the ones named, so it presents them as examples of common image formats. It doesn't name any image extensions beyond those six.